**When `CLAUDE_AGENT_SDK_CLIENT_APP` blocks a request**

Some environment variables, `CLAUDE_AGENT_SDK_CLIENT_APP` among them, have their values copied by Claude Code into a request header. If such a value holds a line break, a NUL byte or a character above `U+00FF`, the header can't carry it and the request isn't sent. You learn which variable is at fault from the trailing description of this error:

```text
Invalid request header from the environment · Fix the environment variable
```